An employee is signed out of Claude for Intune right after sign-in on the company network or VPN, and nowhere else. That pattern directs the admin to the network configuration. Claude for Intune is Anthropic's managed iPhone and iPad app for Enterprise organizations that use Microsoft Intune. The admin should verify that TLS inspection isn't applied to, and that access is allowed for, Microsoft Intune's endpoints.